The effort parameter, supported by several Claude models on Claude Platform, trades intelligence for speed and cost. Tuning effort often works better than switching to another model. The suggested procedure is to begin at the recommended effort level for the model in use, then adjust the level according to results from evals, meaning tests built around the application's own use case.